BM25 is a probabilistic function for ranking documents by keyword relevance. It improves on TF-IDF by taking two additional factors into account: document length and term saturation. Production search engines use it widely, Elasticsearch among them. In the Claude Cookbook contextual retrieval guide (September 13, 2024), BM25 supplies the keyword half of a hybrid search whose other half is embedding-based semantic search.